**Division of labour: what a Go client owes a Claude Managed Agents session**

Streaming a Claude Managed Agents session through the Go SDK (beta, `client.Beta.Sessions.Events`) is a two-way arrangement. The session emits events, and some of them need something from your program.

| Situation | The session | Your Go code |
|---|---|---|
| A tool call needs a decision | Pauses it and sets `EvaluatedPermission` to `anthropic.BetaManagedAgentsAgentEvaluatedPermissionAsk` | Sends an `OfUserToolConfirmation` event to the same `session.ID`, then keeps reading |
| The session waits on the client | Emits `BetaManagedAgentsSessionStatusIdleEvent` with `StopReason.Type` equal to `"requires_action"` | Stays in the loop |
| Something goes wrong | Emits `BetaManagedAgentsSessionErrorEvent` | Reports it and stays in the loop, because work can stay open |
| The agent replies | Emits events on the stream | Reads the reply there |

The decision itself is yours as well. The check usually named `approve` is not supplied by the SDK. You write it with this signature:

```go
func approve(e anthropic.BetaManagedAgentsStreamSessionEventsUnion) bool
```

It may put the question to a person or evaluate a rule of the application. If the run is unattended, it denies.

Checking that your own events were sent also falls to the client. `client.Beta.Sessions.Events.Send` returns two values, a result and an error. In a streaming loop the result is thrown away and the error is tested on the spot, where `params` is an `anthropic.BetaSessionEventSendParams` that holds the confirmation or the user message:

```go
if _, err := client.Beta.Sessions.Events.Send(ctx, session.ID, params); err != nil {
    panic(err)
}
```

The second and third rows of the table are the ones that resemble an ending. A client that leaves on a `"requires_action"` idle event walks away from a session that is waiting on it, and one that leaves on an error event may stop listening while work is still open.